Monday's lesson in a guitar-practice app ended with the learner struggling over barre chords. On Thursday she opened a new conversation, and the tutor had no record of it. The developer wants progress notes to survive from one conversation to the next.

The memory tool on Claude Platform is built for this. It stores and retrieves information across conversations in files the developer controls, so a note saved on Monday can be read back on Thursday.

The memory tool is an Anthropic-schema client tool. Anthropic publishes the schema and trains Claude on it, which spares the developer from designing the tool's interface. The execution is still his: Claude returns a `tool_use` block, his application carries out the call against those files, and it returns a `tool_result` so Claude can continue.